A model request that pushes a session over its spending cap is allowed to finish in Claude Managed Agents (beta). Only afterward does the session stop sending new ones, so the total may exceed the cap by a fraction. What the platform adds up is list cost: all of the session's consumption valued at public list rates. It compares that sum with `max_list_cost`, the ceiling held in the optional `budget` object (`Budget` for C# and Go developers).